**Cognition doesn't run Devin on Claude alone, right? So why send the long autonomous work to Claude?**

Right, Cognition routes across multiple models. Asked by Anthropic what makes Claude suited to the autonomous, long-horizon work Cognition routes to it, CEO Scott Wu named three things. First was following through on long-running tasks. Second was intelligent use of available tools: Devin gives the model the PR itself, the commit history, codebase files, and the ability to ask a clarifying question, and Wu said it takes intelligence to know how to use them, or when to use a tool at all. The third he called more subjective: taking a two-line description and expanding it into the details the user meant, which he said Claude models often do particularly well.